A checkpoint signature check is pass or fail for the Access Transparency log (beta, Compliance API), where a checkpoint is the signed statement committing to all entries so far. A checkpoint that does not pass is to be treated as a verification failure. The rule holds for every key, ECDSA or ML-DSA-65. Report the failure to your Anthropic account representative or to Anthropic support at https://support.claude.com.